**`TeammateIdle`, `TaskCreated`, and `TaskCompleted` hooks in Claude Code**

These three hooks enforce quality gates in Claude Code agent teams, the experimental feature enabled with `CLAUDE_CODE_EXPERIMENTAL_AGENT_TEAMS=1` in which a lead session coordinates teammate sessions.

- `TeammateIdle` runs when a teammate is about to go idle. Exiting with code 2 sends feedback and keeps the teammate working.
- `TaskCreated` runs when a task is being created. Exiting with code 2 prevents creation and sends feedback.
- `TaskCompleted` runs when a task is being marked complete. Exiting with code 2 prevents completion and sends feedback.